# Annotated triage notes: three refused requests on an EFS platform

A platform on Claude Platform offers Enterprise Frontier Safeguards (EFS) to its customers and runs one workspace with EFS on and one without. Its engineer logs the code of every 400 refusal, reading it in Python from the parsed response body:

```python
code = body["error"]["details"]["error_code"]
```

In a workspace with EFS on, an approval refusal carries `storage_not_approved`, `human_review_exemption_not_approved` or `access_transparency_not_approved` in that field.

**Entry 1: `storage_not_approved`, EFS workspace.** The request came from a script that the platform's own team uses to try prompts. A platform's own request is a known cause of these refusals, so the team stopped sending that script's requests through the EFS workspace. A customer request without an approved user profile ID is the other cause to rule out early.

**Entry 2: `human_review_exemption_not_approved`, EFS workspace.** This one carried an approved user profile ID. The engineer next read two features that the customer's approval covers, `storage` and `human_review_exemption`. Had either remained `inactive` after a few minutes, the fix for an inactive feature would apply. Both read `active`, and refusals were still arriving a few minutes later, so the case went to the Anthropic account team.

**Entry 3: `access_transparency_not_approved`, workspace without EFS.** The engineer first suspected a logging mistake, but this code can come from either workspace. Because the refusal happened where EFS is off, the rules for customers without EFS govern the fix.